Kwame, development manager at a neighborhood health education charity, has a finished impact report from Claude. His usual next step is to save three copies and edit each by hand for a different group of supporters, after which the copies no longer sound like one organization.

A follow-up prompt in the same Claude conversation can produce stakeholder-specific versions, each tailored to one audience while keeping a unified voice. He can write:

```
Create a foundation-focused version emphasizing measurable outcomes and cost-effectiveness, a donor version highlighting individual stories and community impact, and a board version with strategic insights and operational metrics.
```

The foundation version stresses results and cost-effectiveness, the donor version brings people and community forward, and the board version carries strategy and operational numbers. Critical metrics in each one still need checking against source records before distribution.